Choosing a tool and filling in its arguments are two separate jobs for Claude, and in the Claude API both rest heavily on what the developer wrote about the tool. "Sends mail" gives little help with either job. "Send an email to one recipient; call this when the user asks for a message to be delivered, and supply the address, subject and body" covers the occasion as well as the usage. That detailed wording goes in the `description` of the tool definition.